**Detecting a full disk from a `claude -p` exit status**

A script that watches only exit codes won't catch every disk-full save failure in Claude Code. A `claude -p` run using `stream-json` output ends with its normal exit code after such a failure, unless the error mentions `output sent to a file`, in which case it returns 1. Text and `json` runs return 1 when a full disk or exhausted quota prevents saving. The failure itself is reported on stderr as `Claude Code could not save`.